`phone_sms:read` and `phone_sms:read:admin` are Zoom classic OAuth scopes for viewing Zoom Phone SMS information, the first covering your own and the second covering all users'. According to `classic-scopes.md` in the Zoom plugin of Anthropic's knowledge-work-plugins repository, both are associated with the same six APIs: Get SMS by message ID, Get user's SMS sessions, Get account's SMS sessions, Get SMS session details, List user's SMS sessions in descending order, and Sync SMS by session ID.